**Quick check: post-migration, which Anthropic SDK namespace deletes only the Skill record and leaves its versions alone?**

Neither one. After you have migrated off the `skills-2025-10-02` beta of the Claude Skills API, a Skill delete behaves identically through `client.skills` and `client.beta.skills`: one call removes the Skill together with all of its versions. The word "beta" in the namespace offers no gentler behavior.

This applies to every language's spelling of the two namespaces, such as `client.Skills` and `client.Beta.Skills` in Go and C#, or `client.skills()` and `client.beta().skills()` in Java and Rust. The old refusal, a 400 error while versions existed, belonged to requests that sent the `skills-2025-10-02` header. If you want a guard against deleting a Skill with versions, build it into your own code.